A long help article does not have to reach Claude as one unbroken string, and it does not have to be cut into several results either. In the Claude Messages API, the article can keep one URL or identifier and one title while its sections are sent as separate passages. A retrieval pipeline would emit a passage about API keys, another about hourly request limits and a third about HTTP status codes, each as an object with `"type": "text"`. Those objects go together in the `content` array of a single `search_result` content block, beneath its `source` and `title`.